Before the first run of a launch-scanning agent, a legal engineer named Arjun reads the list of words that make it raise a flag. He isn't sure that the list matches what his company builds.

The README for Launch Radar, the Claude Managed Agent template in anthropics/claude-for-legal, calls this trigger keyword list opinionated. The list lives in the `launch-watcher` system prompt and includes COPPA, HIPAA, AI vendor names and more. If a product surface doesn't match the defaults, the README says to retune before the first run, or the memo will miss the cases it was built to catch.

It gives four steps. Delete the categories that don't apply to the product. Add domain-specific terms, for which its examples are FedRAMP, PCI, HITRUST, TCPA and biometrics. Retune the severity thresholds against the calibration table. Re-deploy after the changes.